**Troubleshooting: fetching Message Batches results with the Anthropic C# SDK**

*Symptom: code that calls a `Results` method on `client.Messages.Batches` does not compile.*

No method named `Results` exists in the C# SDK. The name to use is `ResultsStreaming`, and it takes the ID of the batch. For the usual workflow, the members you need on `client.Messages.Batches` (where `client` is an `AnthropicClient`) are `Create` for submitting, `Retrieve` for checking status and `ResultsStreaming` for reading outcomes. The corrected loop looks like this:

```csharp
await foreach (var item in client.Messages.Batches.ResultsStreaming(batch.ID))
{
    Console.WriteLine(item.CustomID);
}
```

*Symptom: answers end up attached to the wrong inputs.*

The likely cause is code that pairs the first result with the first request, the second with the second, and so on. The Message Batches API can return results in any order, so position tells you nothing. Match on `item.CustomID` instead, since it identifies the request that produced the result.

*Symptom: batch types or LINQ calls are not found.*

Check the `using` directives. Batch code imports three SDK namespaces, and it builds the client in one line:

```csharp
using System;
using System.Linq;
using System.Threading.Tasks;
using Anthropic;
using Anthropic.Models.Messages;
using Anthropic.Models.Messages.Batches;

AnthropicClient client = new();
```

`System.Linq` matters when you read response text, because the expression `ok.Message.Content.Select(b => b.Value).OfType<TextBlock>()` relies on it. In that expression `ok` is the out variable filled by `item.Result.TryPickSucceeded(out var ok)`, and each block that comes through has a `Text` property.